Eight rows fill the spreadsheet of a developer who generates study flashcards with the Claude API, one per combination of model and `effort`. A colleague votes for the cheapest row, another for the top scorer.

The production cutover decision is read from the Pareto frontier. Each configuration is plotted as eval score against cost per task, and the frontier is the set that no other configuration beats on both. The choice is made among those points. Cost per completed task is the unit, not cost per token, because a cheaper model that fails still bills its tokens and then the retry.

For cutover, the published bar is around fifty cases and at least five trials per configuration. The winner is shadow-run on live traffic first, which roughly doubles production spend while it runs and needs its own approval.